`SKILL.md` is the standard entrypoint for an agent skill, according to a note in the UI Toolkit runbook of the partner-built Zoom plugin for Claude (anthropics/knowledge-work-plugins). The same note adds that `SKILL.md` also serves as a navigation convention for larger skill docs. The runbook gives itself a different status: `skills/ui-toolkit/RUNBOOK.md` is an operational convention that is recommended, and it is not a required skill file.